Several questions about one contract do not call for several uploads. Send the PDF to the Claude Files API a single time, and let every `client.messages.create` call point at the same `file_id`. The upload and the final `client.files.delete` cost nothing, while file content used in messages is billed as input tokens. This Python code runs on SDK 0.124.0 or newer without a beta header; Amazon Bedrock and Google Vertex AI have no Files API.

```python
import anthropic

client = anthropic.Anthropic()

uploaded = client.files.upload(file=("contract.pdf", open("contract.pdf", "rb"), "application/pdf"))
document = {"type": "document", "source": {"type": "file", "file_id": uploaded.id}}

questions = ["What are the key terms and conditions?", "What is the termination clause?"]
for question in questions:
    response = client.messages.create(
        model="claude-opus-5-6",
        max_tokens=16000,
        messages=[{"role": "user", "content": [{"type": "text", "text": question}, document]}],
    )

client.files.delete(uploaded.id)
```